# Troubleshooting: the Claude Agent SDK's cost does not match my bill

**Symptom.** The `total_cost_usd` or `costUSD` values reported by the Claude Agent SDK (TypeScript or Python) add up to a different amount than you were charged.

**Why it happens.** Both fields are estimates made on the client. The SDK calculates them locally, using a price table that was packaged into it at build time. The exception is when a `modelPricing` table is in effect, in which case the bundled table is not the basis for the calculation.

**What to check.**

1. *Have prices changed?* A bundled table reflects the moment the SDK was built, so a later pricing change moves the estimate away from the bill.
2. *Does your installed version know the model?* A model that this SDK version does not recognize can make the figure drift.
3. *Do other billing rules apply?* Some rules cannot be modeled on the client.
4. *Does `usage` show `inference_geo: "us"`?* Data residency pricing is one rule that the SDK does account for. For such a response it charges the tokens at 1.1 times list price, while per-request fees such as web search stay unmultiplied. This handling needs TypeScript Agent SDK v0.3.239 or later, or Python Agent SDK v0.2.144 or later, so compare your installed version against those numbers.

**What to do.** Upgrade if you are below those versions and your responses report that value. Even then, treat some difference as expected. The two fields exist to give you insight during development and an approximate budget. Do not charge end users from them, and do not let them trigger financial decisions. Anything involving real money should rest on your organization's authoritative billing data.